**Decision guide: Does the Kombai plugin match your task?**

Kombai is an Anthropic verified plugin in the Claude plugin marketplace. Three questions, each drawn from how its listing describes it, show whether it fits a given piece of work.

1. **Is the task about a user interface?** The stated purpose of the Kombai plugin is to design and build user interfaces. Both design work and build work on an interface fall within that purpose.
2. **Are you working from Claude Code?** According to the listing, Claude Code is where the plugin is used from, so it suits a person who wants to handle interface work there.
3. **Is the Kombai desktop app installed?** The plugin does its designing and building with the installed Kombai desktop app, which makes the app part of the setup alongside the plugin.

When all three answers are yes, the task matches what the listing describes. For example, a developer who uses Claude Code, has the Kombai desktop app installed and needs to design and then build an interface meets every condition. The entry is at https://claude.com/marketplace/plugins/kombai, where it is marked "Anthropic verified".